Staff at an escape-room booking platform share one broad AWS policy, and the security lead adds a second statement meant to keep them on the limited dashboard login for Claude Platform on AWS. In testing, the full-access option still works.

Signing in to the Claude Console requires the `aws-external-anthropic:AssumeConsole` permission, and the person picks **Admin** or **Developer**. A principal is held to one role only when `AssumeConsole` is allowed solely in an IAM statement that has a condition on `aws-external-anthropic:Capability`, with the value `admin` or `developer`.

Here the old shared policy allows this:

```text
aws-external-anthropic:*
```

That wildcard includes `AssumeConsole` with no condition, and any such statement allows both roles. The fix is to narrow or remove the wildcard and every other unconditioned allow of `AssumeConsole`, leaving only the statement whose `aws-external-anthropic:Capability` condition is `developer`.